Claude in Chrome, Anthropic's Chrome extension for Claude, became available in beta to all Max plan subscribers on November 24, 2025, after three months of testing. Updates shipped since the research preview included scheduled tasks, multi-tab workflows and smarter navigation on sites people use every day. An editor's note on Anthropic's announcement post states that its mentions of Max from before October 30, 2026 include what are now the Max and Ultra plans.